Noah manages customer support for a pet-supply shop. The assistant told a shopper about a return window without looking up the policy, and no test existed that would have caught it. He asks engineering how to prevent a repeat and how to check the fix.

In the `anthropics/commerce-agents` reference, a prompt rule ties each figure, term or order fact to a tool result in the same conversation, and eval cases grade it. The rule belongs to `build_static_system` in the role's `prompt.py`, the role being shopping or merchant.

For testing, the reference replaces having no suite, or having whole-conversation cases, with constructed state, one turn, code graders and a replay gate. The commerce-evals skill covers this, and `/author-commerce-evals` builds the suite. Both patterns appear in the conversion table of `/review-commerce-agent`, in the commerce-builder plugin for Claude Code.